**Q: I care about owning architecture decisions on my team. Am I right that in `/feature-dev` Claude recommends a design but I still get to pick?**

You are right. In Phase 4 (Architecture Design) of Anthropic's Feature Development Plugin, the `code-architect` agents each design an implementation approach. The workflow, as the plugin's README describes it, then has Claude review all the approaches and form an opinion on which one fits the task best. It presents a comparison with trade-offs and a recommendation, and it asks which approach you prefer. The README's OAuth example lists pros and cons for three approaches, recommends Approach 3 (Pragmatic Balance), and ends with "Which approach would you like to use?"